Step 5 of the clinical-trial-protocol skill (anthropics/healthcare, Anthropic's GitHub repository) tells Claude to show an error and exit in two cases. The first is when `step_4_status` in `waypoints/02_protocol_metadata.json` is not "completed"; the message begins:

```
Error: Step 4 must be completed before concatenation.
```

The second is when any of the three section files from Steps 2, 3 and 4 is missing. In both cases the error asks the user to complete the earlier steps first, and no concatenation takes place.